Status codes, headers and other HTTP details of a Messages call can be captured in three steps with the Anthropic Go SDK. First declare a `*http.Response` variable. Next hand its address to the call as a request option. Finally read fields such as `StatusCode` and `Header` from it, alongside `message.Content`. The option that does the capturing is `option.WithResponseInto()`.

```go
var response *http.Response
message, err := client.Messages.New(
	context.TODO(),
	anthropic.MessageNewParams{
		MaxTokens: 1024,
		Messages: []anthropic.MessageParam{
			anthropic.NewUserMessage(anthropic.NewTextBlock("What is a quaternion?")),
		},
		Model: anthropic.ModelClaudeOpus5_6,
	},
	option.WithResponseInto(&response),
)
if err != nil {
	panic(err)
}
fmt.Println(message.Content, response.StatusCode, response.Header)
```